**What a freshly created Managed Agents credential looks like**

Suppose a request names a credential "Example credential" and tags it with `{"environment": "production"}`. The sample reply repeats both values without change, in `display_name` and `metadata`. It shows one RFC 3339 time, `2026-03-15T10:00:00Z`, for both creation and last update, under `created_at` and `updated_at`. Because the credential has not been archived, the field that would hold its archive time is empty: `archived_at` is `null`. This reply comes from Create a Credential (`POST /v1/vaults/{vault_id}/credentials`) in the Claude API's Managed Agents beta.